A student writing her first agent script logs everything that comes back, and the answer she wants is buried among other output. In the Claude Agent SDK for TypeScript, `query()` from `@anthropic-ai/claude-agent-sdk` yields a sequence of messages, which she reads with `for await`. The final answer is in the message whose `type` is `'result'` and whose `subtype` is `'success'`, in its `result` field.

```typescript
import { query } from '@anthropic-ai/claude-agent-sdk'

for await (const message of query({
  prompt: 'Hello!',
  options: { sessionStore: store },
})) {
  if (message.type === 'result' && message.subtype === 'success') {
    console.log(message.result)
  }
}
```

Here `store` is a session store, an adapter that saves transcripts to a backend. The SDK's reference adapters for S3, Redis and Postgres all use this same loop in their examples. They are copied into a project from `examples/session-stores/`, since they aren't published to npm or maintained as production code.